# How to turn on Worktree in each layout of the Claude Desktop Code tab

The **Worktree** option in the Code tab of Claude Desktop runs a session in its own Git worktree, an isolated copy of a project that is a Git repository. It starts off, so you must enable it before the session begins; otherwise Claude works in the project folder itself. The control's position depends on what your window shows.

1. **Current layout.** Look at the row under the prompt box and turn on **Worktree** there.
2. **Earlier layout.** Above the prompt box, next to the branch name, select the **worktree** checkbox.
3. **Third-party provider, prompt box not in the middle.** The row may show the project folder control without **Worktree**. In that case, click the project folder control and enable **Worktree** from there.
4. **Prompt box in the middle of the window.** Open the **Runs on** menu. **Worktree** is at the bottom.
5. **Prompt box in the middle, several folders.** Choose **Branch** in the **Runs on** menu, pick the folder you want isolated, and enable **Worktree** at the bottom of that folder's branch list.

A saved local or SSH environment can carry the choice for you. Set **Worktree** while creating the environment, or later while editing it, and it becomes that environment's default. This is also the route to take when the prompt box is centered and a saved local or SSH environment hides the **Runs on** menu.